A medical writer joins a protocol project midway and needs a quick summary of what is being tested, for which condition and in which patients.

The project was started with the clinical-trial-protocol skill from Anthropic's anthropics/healthcare GitHub repository, so the summary is in `waypoints/intervention_metadata.json`, the file that the skill's initialization step creates for all later steps. Seven fields describe the intervention:

```json
{
  "intervention_id": "generated-identifier",
  "intervention_type": "device" or "drug",
  "intervention_name": "User-provided name",
  "intervention_description": "User-provided description",
  "indication": "User-provided indication/intended use",
  "target_population": "User-provided target population",
  "special_considerations": "User-provided considerations (if any)"
}
```

The excerpt comes from the skill's template, and a real file holds either "device" or "drug" in `intervention_type`. The `intervention_id` is generated from the name, while the other values come from the user's answers. A drug's indication and a device's intended use both go into `indication`. The writer can find the patient group in `target_population` and any listed concerns in `special_considerations`.